**Q: My guess is the corporate-legal setup questions are mostly a formality and the output comes out about the same whatever I say. True?**

No. Every command in Anthropic's corporate-legal plugin reads from the configuration that the cold-start interview writes, so your answers shape all later work. The cold-start-interview skill warns that a generic configuration gives generic output: a default materiality threshold, a default issues-memo format, a default consent style and a default closing-checklist structure. It says that the more specific you are about your real materiality cuts, your real resolution language and your real house format, the more the outputs will look like they came from your desk.